**Screen reader support for the Claude Code transcript in VS Code**

Screen reader support for the transcript was added to Claude Code in VS Code in version 2.1.236, released on August 19, 2026. It brought live announcements for four kinds of events: replies, permission requests, errors and status changes. It also added per-turn heading navigation, so a screen reader user can move through the transcript by headings, one turn at a time.